**Appending an operator note right after Claude's reply returns a 400**

*Claude Opus 5.6 finished a plain text answer, I pushed a `role: "system"` note onto `messages`, and the Messages API rejected the call. What did I break?*

The turn before your note is the problem. A mid-conversation system message that carries content has to pass two checks:

1. **Before it:** a `user` turn, or an `assistant` turn that ends in a server tool result. A plain text reply from Claude doesn't qualify.
2. **After it:** nothing, because it is the final entry in `messages`, or an `assistant` turn.

Any other position gets a 400 error. Hold the note until the next user turn and place it behind that:

```json
[
  { "role": "user", "content": "Draft the release notes." },
  { "role": "assistant", "content": "Here is a first draft." },
  { "role": "user", "content": "Tighten the intro." },
  { "role": "system", "content": "The release version is now 2.4." }
]
```